**Token usage after streaming in Rust**

*My understanding is that streaming costs you the full response object, so I'd lose the output token count. Is that the trade-off with the Claude API Rust SDK?*

No, you can have both. Create an accumulating stream, meaning one where `accumulate()` was called before `.await`, and then call `stream.final_message().await?` once your event loop finishes. It returns the complete message, usage included.

```rust
let mut stream = client.messages().create_stream(params).accumulate().await?;
while let Some(event) = stream.try_next().await? {
    if let Some(text) = event.text_delta() {
        print!("{text}");
    }
}
let message = stream.final_message().await?;
println!("\n{} output tokens", message.usage.output_tokens);
```

The loop shows text incrementally, and the `message` value afterward gives you fields such as `message.usage.output_tokens` for reporting how many tokens Claude generated.